Withdrawing a plugin's skills from claude.ai needs the organization's customer-managed encryption key, and it has to happen before a plugin in the library marketplace is removed. If a Claude Enterprise organization's key is unavailable, the plugin can therefore survive a delete request. The Plugins API signals that outcome with status `400` and the code `cmek_key_disabled`.